**Half of our approved Slack channels were already set up months of tuning ago**

*Some have custom instructions. Do I have to filter those out of my approval script, or back up their settings and restore them afterward?*

Neither is needed. With the Claude Tag API (beta, Claude Enterprise organizations only), running channel setup with `enabled` set to `true` on a channel that is already set up leaves its other settings intact. The custom instructions survive, so one script can cover new and existing channels alike. In C# and Go the field is `Enabled`.

Follow the setup call right away by attaching each Bundle, a named set of access, that the channel needs, so its first session has its tools.